**Working with older MCP clients and servers**

A municipal transit office hired Jonas to write a new client, but one of the servers it must reach was built earlier, reports the date `2025-11-25`, and expects an opening exchange that his code never performs.

The mismatch comes from two approaches within the Model Context Protocol (MCP). Revisions `2025-11-25` and earlier are handshake-based. The current version, `2026-07-28`, has every request declare its protocol version through the `io.modelcontextprotocol/protocolVersion` key in its `_meta` field, and the server accepts or rejects each request independently.

Jonas should follow the MCP specification's Backward Compatibility guidance, which covers interoperability with both servers and clients that implement the handshake-based revisions. It would apply equally if he had a new server and an older client. Clients and servers MAY support multiple protocol versions simultaneously, so his client is allowed to handle both.